List Workspaces is the Claude Platform endpoint that provides the `workspace_id` required by workspace calls in the Rate Limits API, such as `/v1/organizations/workspaces/{workspace_id}/rate_limits`. Its result omits the default workspace unless the request passes `include_default=true`. The IDs, which look like `wrkspc_01JwQvzr7rXLA5AGx3HKfFUJ`, can also be looked up by hand on the Workspaces page of the Claude Console at `platform.claude.com/settings/workspaces`.